**Q: Why does my MCP auth example server quit right at launch when the identity provider is down? No client has even connected yet.**

That is expected. The TypeScript and Python Model Context Protocol (MCP) authorization example servers (protocol version 2026-07-28) download the authorization server's metadata at startup, so they exit when that server is unreachable. The TypeScript example also throws if the metadata request fails or if the metadata's `issuer` differs from your configured `ISSUER`:

```typescript
const metadataResponse = await fetch(METADATA_URL);
if (!metadataResponse.ok) {
  throw new Error(`Metadata request failed: ${metadataResponse.status}`);
}
const oauthMetadata = (await metadataResponse.json()) as OAuthMetadata;
if (oauthMetadata.issuer !== ISSUER) {
  throw new Error(`Unexpected issuer: ${oauthMetadata.issuer}`);
}
```

Here `METADATA_URL` is the metadata's address, and `ISSUER` must be the exact `issuer` value found in that document.